Suppose the Compliance API is off and you need to switch it on, because Anthropic refuses to save Enterprise Frontier Safeguards (beta) for a workspace on Claude Platform on AWS while it is off. With a custom IAM policy, altering that setting takes the `aws-external-anthropic` action `UpdateComplianceSettings`. Viewing Anthropic's approvals for the organization takes a different action, `GetAccountPrograms`. Include both in the policy with `Resource: "*"`.